Two requests came from the same music teacher, Devon, in one afternoon. He wanted a painted-looking picture of an orchestra for a recital poster, and he wanted a way to understand intervals by hearing them instead of reading about them.

Only the second request fits the visuals that Claude draws inside a chat. These inline visuals are diagrams, charts and tools. They are not image generation, so the poster artwork falls outside the feature. The interval lesson suits it well, because inline visuals are often interactive, with sliders, draggable points, buttons and even sound.

Devon can open claude.ai on the web or a Claude desktop app and write, "Show me intervals with something interactive so I can hear what changes." Claude builds the tool beside its explanation. The feature is on all plans while in beta and does not work on mobile yet.